Workload authorization grants (WAG), the by-request Claude Managed Agents beta that lets an agent call an MCP server under its own identity, are not eligible for zero data retention (ZDR) on the Claude API. One exception exists: self-hosted Managed Agents under Legacy ZDR. Sessions in Managed Agents are stateful resources, and their transcripts persist until you delete them.